# Walkthrough: pointing a Slack channel at a different environment

Priya maintains her company's channel settings with the Claude Tag API, which is in beta and open only to Claude Enterprise organizations. She wants to change one channel's `settings.environment_id`, the setting that names an environment or runner pool. Four attempts fail, and each time she reads `error.details.error_code`.

**Attempt 1: `403`, `api_key_scope_missing`.** A `403` is the status for access errors, so the setting isn't the problem yet. Her key has `read:claude_tag`, which covers reads. A change needs `write:claude_tag`, and she switches to a key with that scope.

**Attempt 2: `404`, `environment_not_found`.** Settings and channel errors normally come with `400`, and this code is the single exception. The channel ID in her path is fine. The environment ID she pasted names nothing that her organization can use for this channel, so she corrects the setting.

**Attempt 3: `400`, `environment_archived`.** The corrected ID belongs to an archived environment. She picks an active one.

**Attempt 4: `400`, `runner_pool_restricted`.** The message reads:

```text
settings.environment_id: this place runs on a restricted runner pool, which an organization owner changes in claude.ai
```

Here "place" means a channel or workspace. The channel currently runs on a restricted runner pool, and her request would take it off. A request that would put a channel or workspace onto a restricted pool is refused with the same code. Priya asks an organization owner to make the move in claude.ai.

She then updates her script to branch on these four codes, with a fallback that handles any unlisted code according to its HTTP status.